**Tool definition caching in the Claude Messages API**

Tool definition caching stores a request's `tools` array in the Claude prompt cache. The breakpoint, `"cache_control": {"type": "ephemeral"}`, goes on the final tool, and that tool plus every one defined ahead of it is cached as a single prefix. In this array, `get_time` carries the marker and `get_weather` is covered by it:

```json
"tools": [
  {
    "name": "get_weather",
    "description": "Get the current weather in a given location",
    "input_schema": {
      "type": "object",
      "properties": { "location": { "type": "string" } },
      "required": ["location"]
    }
  },
  {
    "name": "get_time",
    "description": "Get the current time in a given time zone",
    "input_schema": {
      "type": "object",
      "properties": { "timezone": { "type": "string" } },
      "required": ["timezone"]
    },
    "cache_control": { "type": "ephemeral" }
  }
]
```